# Worked Example: A Housing Guide Built with `/legal-clinic:build-guide`

Suppose a supervising attorney runs `/legal-clinic:build-guide`, from the legal-clinic plugin in Anthropic's claude-for-legal repository, for a housing practice. Her answers below are hypothetical.

For **Intake**, she supplies three questions that supplement or replace the generic defaults, two red flags to surface in the intake summary if present, her good-fit criteria for cases the clinic takes, and two refer-out criteria for cases it does not.

For **Pedagogy posture**, which sets how much the skills do versus the student, she can choose `assist`, `guide` or `teach` as the default. Optional overrides exist for client letters, memos and drafts. She keeps `guide` and overrides two document types, leaving `pedagogy_posture_draft` unset:

```markdown
`pedagogy_posture_default: guide`

Per-document overrides (optional):
- `pedagogy_posture_client_letter: teach`
- `pedagogy_posture_memo: assist`
```

She adds a rationale of one or two sentences, so that next semester's supervising attorney understands the choice.

For **Review gates**, she picks four and inherits three:

```markdown
| Work product | Gate |
|---|---|
| Intake summary | supervisor reviews at case rounds |
| Memo (internal) | supervisor reviews |
| Client letter — routine | student sends directly |
| Client letter — substantive | supervisor (fixed) |
| Draft filing | supervisor (fixed) |
| Court-facing status | supervisor (fixed) |
| Research roadmap | student works from it directly |
```

She says she wants no skills from other plugins. The skill tells Claude to fill each section from her answers and not to invent content, and a section may stay empty only if she said so. Cross-plugin checks can therefore be left empty here.

The closing "Guide written" confirmation would then summarize three custom questions, two red flags, two refer-out criteria, a `guide` default with overrides for client letters and memos, what routes to supervisor versus student, and zero cross-plugin skills wired in.